The Postman plugin is listed in the Claude plugin marketplace as an add-on for Claude Code. Its listing describes it as offering "Full API lifecycle management for Claude Code," meaning it covers API work across several stages, from discovering APIs to testing and documenting them. The plugin is powered by the Postman MCP Server, the server that sits behind its API features.